Kenji, a game developer, has drafted instructions for a Claude Code helper that searches his level files. He wants to label it, say when it applies and keep it to tools for reading and searching.

Those settings belong in the YAML frontmatter, the block between `---` lines at the top of a skill's `SKILL.md` file. The skills reference in the claude-code-setup plugin lists these fields:

```yaml
---
name: skill-name
description: What this skill does and when to use it
disable-model-invocation: true  # Only user can invoke (for side effects)
user-invocable: false           # Only Claude can invoke (for background knowledge)
allowed-tools: Read, Grep, Glob # Restrict tool access
context: fork                   # Run in isolated subagent
agent: Explore                  # Which agent type when forked
---
```

Kenji sets `name` as the label and uses `description` for what the skill does and when to use it. The line `allowed-tools: Read, Grep, Glob` restricts tool access. The other fields control who invokes the skill and where it runs.